Claude Platform on AWS puts the Claude Developer Platform behind AWS infrastructure while Anthropic remains the operator of the service. AWS contributes three pieces. Authentication uses SigV4, the AWS request-signing scheme. Access control uses AWS IAM. Billing runs through AWS Marketplace. A developer on this service therefore signs requests with AWS credentials, manages permissions in IAM and pays through AWS Marketplace, all while calling a platform that Anthropic itself runs.